**Email, calendar and office suite share one server**

Three categories in the connector table of Anthropic's productivity plugin have no entry under "Other options": office suite, calendar and email. In the plugin's files they appear as the placeholders `~~office suite`, `~~calendar` and `~~email`, each meaning the tool the user connects in that category. The plugin, part of the anthropics/knowledge-work-plugins repository, includes the same server for all three of them, and that server is Microsoft 365.